**Count the occurrences before replacing**

A line such as `return False` can occur several times in one Python file, and replacing it blindly could alter code that nobody meant to touch. An application serving the Claude API text editor tool (`str_replace_based_edit_tool`) avoids this by confirming that a `str_replace` call's `old_str` is found in exactly one place. With multiple matches or none, it reports an error to Claude in the `tool_result`, and with a single match it makes the edit. This safeguard against unintended edits is called unique matching.